**Q: Finance asked whether failed turns can cost us anything. I said no, since the user never received a reply. We run self-hosted Claude Managed Agents with streaming, through a model gateway that buffers responses. Was I right?**

No, and that answer needs correcting. With streaming on, a gateway that buffers can hold a reply longer than `limits.stream_idle_timeout`, which defaults to 5 minutes. The server then retries, and it keeps retrying until the turn fails. Any of those attempts might be billed, so a single failed turn can carry several charges while delivering nothing.

Long replies are the ones that run into this. Turn off buffering in the gateway, or turn off streaming if buffering can't be disabled.